A secondhand bookstore has many small helper agents, each given a box of titles to look up and list. They need to be quick. On Claude Fable 5.2, `low` effort fits: it suits well-specified tasks, quick back-and-forth, and high-volume workloads such as intelligent and fast subagents.

The owner notices some helpers quit after a lookup times out. Claude Fable 5.2 is more likely to stop early at lower effort, so agentic work at `low` or `medium` should carry system prompt text about finishing the whole task. Anthropic's suggested text opens this way:

```text
# Finishing work
Please avoid stopping while you still owe work the user asked for. Be persistent and do not stop unless needed.
```

It goes on to say that errors and timeouts should be worked through, while deliberate blockers are left alone and reported. Add it in new conversations only, to avoid a 400 error from the prefix check.